The change-request skill in Anthropic's Operations plugin lists five communication principles for handling a change. They are to explain the **why** before the **what**, to communicate early and often, to use multiple channels, to acknowledge what's being lost and not just what's being gained, and to provide a clear path for questions and concerns. The skill places them under the heading "Communication Principles".